**Q:** Is there anything above `high` effort for Claude? If so, what stops the top level from thinking forever?

**A:** Two effort levels sit above `high` for adaptive thinking, the feature where a supported model such as Claude Opus 5.6 decides for each request whether and how long to think.

`xhigh` makes Claude think more readily and more deeply than it does at `high`, and it is meant for long exploration. `max` is the top: Claude thinks the most readily and the most deeply of any level.

What stops `max` is the `max_tokens` value in your Messages API request, which is the only limit on length at that level. Leave room there, because at `high` effort and above Claude is more likely to use all of `max_tokens`.